**New here. What is the environment service key in Claude Managed Agents for, and is a `.env` file an okay home for it?**

The environment service key, `ANTHROPIC_ENVIRONMENT_KEY`, is what lets a self-hosted worker in Managed Agents (beta) poll its environment's work queue and submit results back to sessions.

A `.env` file is the wrong place. Keep the key in a secrets manager, and leave it out of both environment files and sandbox images.

Rotate it immediately if you think it may have been exposed: revoke it and generate a replacement. Anthropic can spot anomalous usage patterns but can't know that your key was compromised. Revocation is validated on every request, so it takes effect on the worker's next call. Workers that use Managed Agents through a cloud platform authenticate with that platform's credentials instead.